Claude for Manufacturing's computed-figures rule, in Anthropic's file `computed-figures.md`, requires that "A subtotal reconciles to its total in the block itself." The block is the figures block, a code-produced table listing each number that a skill reports. In the file's example, if 126 records matched, the exact and normalized rows add to 126, and each of those rows equals the sum of the classes it is made of. A block that does not add up is fixed before anything is written from it.